A brewery's tasting-notes tool is expanding to a second AWS region, and its developer needs two answers: which Claude models exist on Amazon Bedrock, and which IDs can be called from the new region. Each question has its own listing.

For callable IDs, the AWS CLI prints the inference profile IDs available from a region. Replace `us-west-2` with the region in question:

```bash
aws bedrock list-inference-profiles --region us-west-2
```

For the full catalog, Boto3's `list_foundation_models(byProvider="anthropic")` returns the base model IDs of all Claude models available through Bedrock.

The two kinds of ID differ. An inference profile ID such as `global.anthropic.claude-opus-5-5` is a prefix, a period and the base ID `anthropic.claude-opus-5-5`. In most AWS regions, a request that passes the bare base ID fails with an HTTP 400 error, so requests should use a value from the first listing.